Picture a homework document, separate from a calculus chapter, holding 15 integration by parts problems sorted by difficulty. Each solution template shows the choice of u and dv, while the integration steps stay blank for students to fill in. An instructor can obtain this kind of scaffolded practice through a follow-up request to Claude, which generates problem sets that match the course content and include suitable solution frameworks.